A multipart part named `files`, with no brackets, goes unread when a Claude Enterprise organization uploads a Plugin through the Claude Plugins API. The Create Plugin endpoint, `POST /v1/organizations/plugins`, reads the version's files from parts named `files[]`. The cURL option below sends a skill file under the correct part name and places it at `skills/review-pr/SKILL.md` inside the Plugin:

```
-F 'files[]=@SKILL.md;filename=skills/review-pr/SKILL.md'
```